**String checks on tool inputs broke after a model upgrade**

*We moved to a newer Claude model on the Claude API, and tests that compare tool inputs against saved JSON strings started failing. The values look fine to me. What changed?*

The likely difference is escaping. Claude model versions differ in how they escape Unicode characters and forward slashes in the serialized JSON of tool inputs, which are the arguments Claude supplies when it calls your tool. A string saved from one version may therefore not match, character for character, what a newer version produces.

As a JSON illustration, `"a/b"` and `"a\/b"` are different text but decode to the same value. A raw comparison rejects the pair, while a comparison of parsed values accepts it. Parse the input with `json.loads()` in Python or `JSON.parse()` in JavaScript, then compare.